Thinking does not have to follow the JSON schema when a Claude API request uses structured outputs on Claude 5.5 and earlier models, Claude Mythos Preview among them. The API compiles the schema into a grammar, yet the thinking part of the response is unconstrained by it. The reason is the grammar state reset that happens between sections of the response.